**About 2 hours on one Zoom SDK bug**

Roughly 2 hours went into tracking down a single defect during development with the Zoom Windows Meeting SDK, and the developers involved said no other bug was harder to find. The defect was the absence of a Windows message loop, a condition that stops callbacks from firing. The developers were the authors of zoom-meeting-sdk-windows, the skill for Windows in the partner-built Zoom plugin published in Anthropic's knowledge-work-plugins GitHub repository.